A platform engineer's company uses Claude Code and is now adding Claude Tag in Slack. She searches the settings for a second, Slack-specific place to connect GitHub and assumes each product needs its own connection.

There is one place. GitHub is linked at **Organization settings > Git providers**, at `claude.ai/admin-settings/source-control`. That page is shared between Claude Tag and Claude Code, and one connection serves both products.

An admin starting from Claude Tag admin settings has a shortcut to the same page: on the **Claude's connectors** tab under **Claude's access**, click **Add** and select **GitHub**. This route works until the Claude GitHub App, Claude's own GitHub identity, is installed. Whichever route is used, the person completing the link must be both a GitHub organization owner and an Owner in the Claude organization.